**Threads may use the worker or a lead copy; runs get the worker**

A developer wants a `claude-opus-5-6` lead in Claude Managed Agents (beta) to spawn either a cheap worker or a copy of itself as a thread, to list just that worker for workflow runs, and to switch inline agents off in both places. Two blocks express this in Python, where `worker.id` is the worker agent's ID:

```python
subagents = {"type": "enabled", "predefined_agents": [worker.id, {"type": "self"}],
             "inline_agents": {"type": "disabled"}}
workflows = {"type": "enabled", "predefined_agents": [worker.id],
             "inline_agents": {"type": "disabled"}}
multiagent = {"type": "multiagent_20261001", "subagents": subagents, "workflows": workflows}
```

Pass the result as the `multiagent` argument of `client.beta.agents.create`.